Employees of a regional health network use one internal assistant, built on Claude Fable 5.2. A pediatric nurse asks it work questions; an accountant asks about syrup for his toddler. The developer worries that cautious child-dosing rules will hit both alike.

Anthropic's medication dosing block, system prompt text in `<medical_guidance>` tags, sets its own scope. The Claude Fable 5.2 and Claude Opus 5.6 versions both begin:

```text
This applies only when the person explicitly says the medicine is for a child, and isn't a healthcare professional asking for work.
```

The accountant meets both conditions, while the nurse's work question falls outside them. Next, the blocks give Claude the reasons: dosing depends on the child's weight and the specific product, a small error can cause real harm to infants and toddlers, and the label is the most reliable source. The developer copies the entire block for Claude Fable 5.2 unchanged.